**Q: I work in program integrity and review government claims all day. Does Claude for Healthcare have anything for spotting suspicious billing, and what would I get back?**

Yes, the skill is called fraud-detection. Part of the Claude for Healthcare plugin in the anthropics/healthcare repository, it screens a corpus of Medicare/Medicaid claims for fraud, waste and abuse.

Its output is a set of investigation referrals that are ranked and fully cited. The intended recipients are an SIU (special investigations unit) or a program-integrity team such as yours. In short, the input is a Medicare/Medicaid claims corpus, and the result is an ordered list of referrals for investigation, each backed by citations.